**What are the big traps to know about before building with the Zoom Video SDK on Linux?**

The video-sdk/linux skill in the partner-built Zoom plugin, part of Anthropic's knowledge-work-plugins repository, names five critical gotchas. First, Linux has no Canvas API, so you render video yourself from the Raw Data Pipe. Second, PulseAudio is required for raw audio functions. Third, the SDK depends on its own bundled Qt5 libraries rather than the system Qt5. Fourth, raw data should always use heap memory mode for video, share and audio. Fifth, Docker and other headless environments have no audio devices, so an app there needs a virtual audio speaker and mic.